**Claude Code Q&A: custom slash commands in subdirectories**

*I put a custom command at `.claude/commands/frontend/component.md`. I'm told Claude Code 1.0.45 made the folder part of the command's name. Is that so?*

Yes. Claude Code 1.0.45 restored namespacing in custom slash command names based on subdirectories. Your file happens to be the exact example from the release note. With that change it was invoked as:

```
/frontend:component
```

and no longer as `/component`. The subdirectory name `frontend` comes first, followed by a colon and then the file's name without `.md`. The note uses the word "Restored", so 1.0.45 brought this naming back and did not introduce it for the first time.